A consultant has spent an afternoon checking a rewritten payroll system on a client's locked-down laptop. She worries that the whole check will collapse at the last moment if the summary page cannot be regenerated there.

The Code Modernization plugin for Claude Code plans for this. Its `/code-modernization:modernize-verify` command re-checks modernized code against the legacy code, and at the end it tells Claude to refresh the report and then name the next step:

```
python3 "${CLAUDE_PLUGIN_ROOT}/scripts/build_report.py" $system
```

Here `$system` is the name of the system being checked. The command calls this refresh "a convenience", which is why it does not block anything. If the script fails, or if `python3` is missing, Claude says so in one line and carries on, so the consultant is still told what to do next.